To run an evaluation of natural-language-to-SQL generation from Anthropic's claude-cookbooks repository, the place to begin is `evaluation/README.md`, which gives the instructions. The scripts beside it in `evaluation/` use Promptfoo. Readers looking for example and test data will find it under `data/`, while the tutorial itself is the notebook `guide.ipynb`. All of these paths are relative to `capabilities/text_to_sql`, and together they form the guide called Text-to-SQL with Claude.